**Seventeen tools with the ns_ prefix**

Seventeen tools, each starting with `ns_`, make up the tool list for connecting Claude to NetSuite. Names such as `ns_getRecord`, `ns_runReport` and `ns_selector_app` all follow that pattern, with no exceptions among the 17. They appear under the heading Tools on the Claude marketplace listing called NetSuite, whose address is claude.com/marketplace/plugins/oracle-netsuite.